A team building a logistics routing engine wants an agent to read their code and push fixes. Their first plan is to copy the repository into the agent's workspace and leave an access token in a file there so that Git commands work.

Self-hosted Claude Managed Agents makes this unnecessary. A session can start with the Git repository already cloned in its sandbox, the environment where the agent works, so the agent can read the code and push changes. The team's self-hosted server relays the Git traffic and adds the access token on the way, so the token never enters the sandbox.

To set it up, the team allows the Git host in the server's settings file, since sessions can use only allowed hosts. Then they add a `github_repository` resource with the repository's HTTPS URL and the token when creating the session.